**`drop_block_probe.py` run modes**

`drop_block_probe.py` is a Python script that replays captured Claude API requests, one conversation per file, to test preserved thinking: the check on models such as Claude Fable 5.1 that thinking blocks still match their earlier history.

```text
python3 shared/preserved-thinking-migration/drop_block_probe.py captures/ --dry-run
python3 shared/preserved-thinking-migration/drop_block_probe.py captures/ --yes --count-tokens --mode error
python3 shared/preserved-thinking-migration/drop_block_probe.py captures/ --yes --json probe.json
python3 shared/preserved-thinking-migration/drop_block_probe.py captures/ --yes --mode error
```

The first command validates the capture and prints the plan without sending. The second is the free token-counting pass. The third is the `drop_block` replay, and the fourth replays with `prefix_mismatch_behavior` "error" to obtain the 400 text.